**Q: Didn't SEP-985 invent a new endpoint that every MCP server suddenly had to add? That hardly sounds compatible.**

The endpoint was not new. According to SEP-985, the Model Context Protocol (MCP) proposal created on 2025-07-16, MCP already defined the `.well-known` metadata path as a MUST-support location. That path, `/.well-known/oauth-protected-resource`, serves protected resource metadata, the document that tells a client which authorization server to use.

The proposal's addition was the client behavior: falling back to that path when a 401 response has no WWW-Authenticate header or the header omits `resource_metadata`. Reusing an already required location, while also keeping the header, is why the proposal calls itself fully backward-compatible. Since SEP-985 is a Final, historical record, the current MCP specification is the authority on what servers must support now.